**I run a Claude apps gateway. What do developers see when they hit their spend limit, and can I add my own wording?**

Claude Code 2.1.319 reworked that error so that it reads like "spend limit reached · resets Dec 1". Your own wording can follow: if `admin.blocked_message` is set, the gateway shows it after that line. A later release changed the reset to show in the developer's local time, such as "resets 4pm (America/Los_Angeles)".

Version 2.1.319 also improved the gateway's warnings about a failed upstream call. Each warning now names the upstream that failed, where before it named only the upstream's provider.